**Q: A colleague told me the OIG exclusion list is one download in the anthropics/healthcare fraud-detection skill whose address stays put. True?**

A: Your colleague is right. The skill's `REFERENCE-DATA.md` lists the OIG exclusions as a monthly CSV with a stable URL:

```
oig.hhs.gov/exclusions/downloadables/UPDATED.csv
```

The file loads into the `leie` table under the fetch kind `csv`, and that table feeds two of the skill's deterministic claim checks, detectors D3 and D10. By contrast, the filename patterns of the NCCI, Physician Fee Schedule and add-on code files from CMS shift every few quarters.